`npm`, `archive`, and `command` plugin sources in Claude Code fall outside tag-based resolution, which matches a dependency's version constraint to git tags and works only for git-backed sources. A user can therefore end up with a version of such a dependency that lies outside the declared range. Claude Code still checks the constraint at plugin load and disables the dependent plugin when the installed version fails it.